**Annotated listing: eight lines of Python that dump Claude rate limits**

This listing uses the Anthropic Python SDK to call the Rate Limits API, which reports the limits configured for an organization.

```python
client = anthropic.Anthropic()

rate_limits = client.organization.rate_limits.list()

# Automatically fetches more pages as needed.
for entry in rate_limits:
    models = f" ({', '.join(entry.models)})" if entry.models else ""
    print(f"{entry.group.type}{models}")
    for limit in entry.limits:
        print(f"  {limit.type}: {limit.value}")
```

**The constructor.** No key is passed, because the default client looks for the Admin API key in `ANTHROPIC_API_KEY`. The CLI reads the same variable.

**The outer loop.** Iteration fetches further pages automatically. One `entry` stands for one rate limit group, identified by a `group` object that always holds a `type` and an opaque `id` beginning with `rlg_`.

**The conditional.** A `model_group` entry lists in `models` every model ID and alias that counts against its shared limits. All other group types have `models` equal to `null` and no `display_name`, so the guard substitutes an empty string where there is nothing to join.

**The inner loop.** `limits` holds `{type, value}` pairs. Limiter types include `requests_per_minute`, `input_tokens_per_minute` and `output_tokens_per_minute`, and `value` is the configured limit.

**Changing the second line.** Workspace limits live on a separate resource nested under workspaces, and the spelling varies by language:

| Language | Organization | Workspace |
|---|---|---|
| Python | `client.organization.rate_limits` | `client.organization.workspaces.rate_limits` |
| Rust | `client.organization().rate_limits()` | `client.organization().workspaces().rate_limits()` |
| Java | `client.organization().rateLimits()` | `client.organization().workspaces().rateLimits()` |

Rust and Java reach each step through a method call, while Python uses attributes.